`tool_use` and `tool_result` blocks are counted in a special way in the prompt cache lookback window on the Claude API, the 20 positions searched backward from a breakpoint for an earlier cache entry. A run of consecutive `tool_use` blocks takes up one position, and a run of consecutive `tool_result` blocks also takes up one. As a result, a turn containing many parallel tool calls does not by itself push the previous request's entry out of the window.